To change a preference in Anthropic's law-student plugin, a student can simply state the change in words. The two example requests offered are "update my playbook to prefer X" and "change my escalation threshold to Y", and in each case the relevant skill will write the change. Students are told this option is always open to them in the note that ends the cold-start-interview skill, the plugin's setup interview in the claude-for-legal GitHub repository.